**Q: I still have workloads on `claude-opus-4-6` and `claude-haiku-4-5-20251001`. Would Claude Managed Agents force me onto the newest models?**

Both of those IDs are supported, so no upgrade is forced. Claude Managed Agents (beta) supports these models, grouped by family:

- Fable: `claude-fable-5-2`, `claude-fable-5-1`, `claude-fable-5`
- Mythos: `claude-mythos-5-2`, `claude-mythos-5-1`, `claude-mythos-5`, `claude-mythos-preview`
- Opus: `claude-opus-5-6`, `claude-opus-5-5`, `claude-opus-5`, `claude-opus-4-8`, `claude-opus-4-7`, `claude-opus-4-6`, `claude-opus-4-5-20251101`
- Sonnet: `claude-sonnet-5-6`, `claude-sonnet-5-5`, `claude-sonnet-5`, `claude-sonnet-4-6`
- Haiku: `claude-haiku-5-5`, `claude-haiku-4-5-20251001`

The chosen ID goes in the agent's required `model` field. Two of the IDs carry a date suffix, `claude-haiku-4-5-20251001` and `claude-opus-4-5-20251101`, so copy those in full.